The sprint board at a bike-share operator has three open tickets for its rebalancing agent's Go receiver: fetch the agent's skills, execute whatever tools it asks for, and send the outputs back. Each ticket is estimated at days.

All three can be closed without writing that code. Claude Managed Agents self-hosted workers (beta on the Claude API and Claude Platform on AWS) have an SDK method for exactly one claimed work item, meaning one job taken from the environment's queue. In Go it is `HandleItem()`, in Python `handle_item()`, and in TypeScript `handleItem()`. The method downloads skills, runs the tool calls, posts results back, and returns.

The webhook handler's job is to react to `session.status_run_started`, drain the queue, and call the method per item. One exception applies: users of Claude Models on Google Cloud (Anthropic managed) implement their own worker instead of using the SDK worker.